**Claude API: which path lists a workspace's members, and which one adds a member?**

It is the same path for both, and the HTTP method decides the operation. Among the Claude API's beta organization endpoints, List Workspace Members is the `GET` and Create Workspace Member is the `POST`:

```
GET  /v1/organizations/workspaces/{workspace_id}/members
POST /v1/organizations/workspaces/{workspace_id}/members
```

Neither path includes a user ID. Operations on a single existing member (getting, updating or deleting) use a longer path that ends in `/members/{user_id}`.